**Sending `mode` with `rbac_group_order` and `rbac_group_order_version`**

Sending `mode` together with the current `rbac_group_order` and `rbac_group_order_version` to Update Claude Code Managed Settings Configuration makes the mode switch conditional. The Claude Code managed settings mode changes only if the RBAC Group order has not changed since the read that supplied those two values; a changed order returns `409`. The endpoint is `POST /v1/organizations/claude_code/managed_settings/configuration`, in beta for Claude Enterprise organizations only.

```json
{
  "mode": {"type": "rbac_groups"},
  "rbac_group_order": ["rbac_group_012rppKaSVsmTo6NqRDXQXNF"],
  "rbac_group_order_version": "<version from the read>"
}
```